A front-end developer at a tutoring company has one afternoon to prove that a student can join a video lesson from inside the company's React app. She wants the smallest possible first step, with the polish left for later.

The Zoom plugin for Claude, found in the partner-built section of Anthropic's knowledge-work-plugins GitHub repository, includes a Meeting SDK for Web file aimed at that stage: the Component View (React) example. It describes itself as a minimal "get it to join" shape for Component View, an embeddable meeting experience, in a React app.

The example is meant as a starting point, to be used before adding more layout, state and event handling. She should therefore treat a successful join as the first milestone. For the full integration and event patterns, the example sends her on to `../component-view/SKILL.md`.